**A design partner wants to pilot our unpublished Linked billing app with a $500 monthly limit. We're an invoiced account, so the small testing ceiling shouldn't bind us, right?**

It does bind you. Invoiced billing, where Anthropic invoices your organization for API usage and you buy no prepaid credits, changes nothing while the app is in testing. Whoever links for your partner must be on the app's **Test users** list, and must set a monthly spend cap of $50 USD or less. The spend cap limits what you can bill that customer each month, and **Continue without a limit** isn't offered during testing.

The invoiced-billing differences begin after testing. Once the app is live, your partner can raise or remove the saved cap. Linked billing is in beta as part of Claude Platform OAuth.